**Q: Fields for Grep in a Claude Code PreToolUse hook? Also, what's the default output format?**

`Grep` searches file contents with regular expressions, and its `tool_input` can contain six fields:

- `pattern`: the regular expression, such as `"TODO.*fix"`
- `path`: optional file or directory to search in
- `glob`: optional glob pattern that filters files, such as `"*.ts"`
- `output_mode`: `"content"`, `"files_with_matches"`, or `"count"`
- `-i`: boolean for case-insensitive search
- `multiline`: boolean that enables multiline matching

The default `output_mode` is `"files_with_matches"`. Note that the case-insensitivity key is literally `-i`, hyphen included:

```json
{
  "pattern": "TODO.*fix",
  "path": "/path/to/dir",
  "glob": "*.ts",
  "output_mode": "content",
  "-i": true,
  "multiline": false
}
```